Suppose a shell exports `ANTHROPIC_API_KEY` or `ANTHROPIC_AUTH_TOKEN`, but a C# program needs the Claude API credentials of a particular profile. With version 13 of the `Anthropic` package, which uses API version `2026-10-21`, those variables do not get in the way. A credential supplied in code is used alone, without consulting credential variables or on-disk profiles, and asking for a profile by name yields that profile's credentials. The call that does this is `AnthropicCredentials.Resolve(profile: "name")`.